**Q: Our old config has several `budget_tokens` values for different jobs. Can someone post the formula for converting each one to an effort setting on Claude Sonnet 5.6?**

There is no formula to post. A `budget_tokens` value has no fixed mapping to an effort level, so the choice comes from testing. Claude Sonnet 5.6 rejects thinking budgets with a 400 error. For each job, remove the budget, switch to adaptive thinking (the model determines when and how much to think), and set `output_config.effort`. Start at `medium` and compare two or three levels.

One more change is easy to miss. By default, Claude Sonnet 5.6 returns `thinking` blocks without text. If your jobs read the thinking text, ask for summaries by setting `display` to `"summarized"` in the thinking configuration.